A volunteer at a small-town history society wants color versions of old street scenes for an exhibit. Before he adds anything to Claude, he wants to know exactly what comes in the package and which outside site it talks to.

The Claude marketplace listing for the Colorize Photos plugin answers this under "What's included," where it shows two components. The first is Megascenes Colorize Photos, a connector, meaning the piece that links to an outside service; it connects to megascenes.com. The second is a skill named colorize-photos, which the listing describes as being for use whenever a person asks for a colorized photo. The connection to megascenes.com fits the plugin's stated purpose, since the black and white photos it works on come from the user's MegaScenes library. Those two items are the full set the listing shows.